**`/analytics/usage` and `/analytics/cost` called by a parent organization**

`GET /v1/organizations/analytics/usage` and `GET /v1/organizations/analytics/cost`, the two endpoints of Claude's beta Usage and Cost Analytics API, can both cover a parent organization's child organizations, meaning the organizations linked under it. The credential is a key with the `read:analytics` scope, created at the parent organization level. Unless a parameter says otherwise, every row adds up usage or cost over the children. Children that have HIPAA readiness enabled are not part of that sum, and the response gives no sign of the omission.